A chief information officer at an insurer has to tell the board how long an AI rollout might take, and he wants a published figure to compare against. Anthropic's case study on Athena Intelligence, a startup whose autonomous agent runs mostly on Claude, supplies one. It reports that, with Claude, Athena deploys production enterprise workflows in 4–8 weeks. The comparison it gives is an industry standard of 6–12 months for traditional enterprise AI deployments to go live. The case study makes a second speed claim about life after launch: multi-step analyst workflows are compressed from days to hours. Its examples sit at both ends of the deployment range, with a Fortune 500 company deployed in four weeks and a global professional services firm in production in eight.